A commercial lender has a revolver renewal going to committee on Thursday, with statements in a deal folder, a half-built spread (the Excel model of the borrower's financials) and an empty memo template. She wonders whether one chat window can handle all of it.

The Claude Academy credit memo workflow divides the job across three places. It begins in a conversation with Claude in Claude Cowork, where Claude reads the spread, runs the ratios and checks them against policy. Cell edits then happen in Claude for Excel, with the workbook open. Finally, she opens the memo template in Claude for Word, where the writeup is drafted.

The division of responsibility stays fixed throughout: Claude pulls the spreads and runs the ratios, and she makes the credit decision, such as whether a covenant miss calls for a waiver request or a reset.